**Q: I'm pitching a small internal tool on top of Claude Enterprise project cost data. What jobs are these reports actually meant for?**

Four jobs fit the Usage and Cost Analytics API's beta reports by claude.ai project and project tag, which are limited to Claude Enterprise organizations:

- **Chargeback:** bill project work to a cost center, a client-matter number or another code, stored as a project tag such as `cost_code`.
- **Ranking:** see which projects cost the most.
- **Narrow lookups:** pull the numbers for a single project or a single code.
- **Integration:** load each project's usage and cost into your own systems.

If your users only need totals or a CSV file, the spend by project or tag page in claude.ai provides those without code, for the periods that it offers.